Ten minutes ago, Yuki's admin finished linking an external service to @Claude. Yuki, a support lead, went back to the Slack thread she had been using all morning, tagged @Claude again, and found the new integration was not available there. She suspects the setup failed.

Timing accounts for what she sees. The `config-guide` skill of the claude-tag-troubleshoot plugin states that a connection, meaning an authenticated link to an external service installed under claude.ai → admin settings → Claude in Slack, takes effect on the next new session. Existing Slack threads keep the configuration they were started with. Yuki's thread began before the connection was added, so it still runs with the older configuration.

The fix is to start a fresh Slack thread and tag @Claude there, which lets her use the new connection.